**Q: I was about to hand-write an HTML page linking the reports for our summarizer flow and our router flow, which are climbing at the same time. Is that already solved?**

It is, if you have the full report viewer. The claude-api skill's `/claude-api hillclimb` workflow keeps each flow in its own directory, `.claude/hillclimb/<flow>/`. Pass the parent directory with `--index`:

```
build-report.mjs --index .claude/hillclimb/
```

That writes an `index.html` with a link to every child flow's report, intended for your situation of several flows running in parallel. Run the script with `node` or `bun`; its path is `shared/evals/report/build-report.mjs`, relative to the skill's base directory. Indexing is a full-viewer feature, so a setup with only `build-report-lite.mjs` doesn't include it.